Noor, a product manager who codes a little, has added her Anthropic API key to the `.env` file and installed the dependencies for the Model Context Protocol (MCP) chatbot in Claude Academy's course "Building with the Claude API". She is staring at her terminal, unsure what to type or what success looks like.

She first navigates to the project directory, the folder that holds `main.py`. From there, the command depends on her tooling. UV is the recommended choice, and standard Python also works:

```bash
# If using UV (recommended)
uv run main.py

# If using standard Python
python main.py
```

When the application starts successfully, a chat prompt appears. To confirm that the setup works beyond just launching, she can type "what's 1+1?" and check that the answer is 2.